At an agricultural research institute, Ngozi's security software let a Windows program start only if its signature was on an approved list. She had been pinning each vendor's exact certificate and editing the list by hand whenever a program was blocked after an update.

For the Claude Science desktop app on Windows, a publisher rule avoids that chore. The app is signed by Anthropic, PBC, and security software that allows apps by signature should allow that publisher, Anthropic, PBC, rather than one exact certificate. The reason is that a renewed certificate has a new thumbprint, the value that identifies one specific certificate, so a rule tied to the old certificate won't match the new one. Access to the standalone app ended on December 16, 2026 (January 8, 2027 for Enterprise), and Claude Science is now in Claude.